Organization-wide List chats queries in the Compliance API, meaning Claude Enterprise requests without `user_ids[]`, follow four rules. Time bounds must match the sort key: `created_at.*` goes with the default `order_by=created_at`, and `updated_at.*` goes with `order_by=updated_at`. Cursors are opaque and tied to the sort key, so an `after_id` issued under one `order_by` value draws a 400 error under the other. Backward paging with `before_id` is unsupported. The `project_ids[]` filter is unavailable.